# Multi Round-Trip Requests in the Model Context Protocol

A Model Context Protocol (MCP) server sometimes discovers, partway through a client request, that it lacks something: an answer from the user, a model completion, or the client's list of roots. Version 2026-07-28 of the MCP specification introduced Multi Round-Trip Requests (MRTR) for this situation. MRTR replaced the older approach, in which the server sent requests of its own to the client. The change was breaking, and server-initiated requests are no longer supported.

## The four steps

1. The client sends its request with the parameters that the operation needs.
2. The server decides that it cannot finish yet and responds by asking for more information.
3. The client collects that information, from the user or from elsewhere, and retries the original request with the information included.
4. The server finds that it now has enough to proceed and returns the final result.

In this exchange the server only ever responds. Its request for input travels inside its answer to the client's first call.

## What the pattern saves

MRTR standardizes how a server asks for input during a client request, and it does so without demanding two pieces of infrastructure. Server instances need no storage layer shared among them, and the deployment needs no stateful load balancing.

## The three types

| Type | Role |
| - | - |
| `InputRequests` | What the server asks the client to supply |
| `InputResponses` | What the client sends back as answers |
| `InputRequiredResult` | The result announcing that more input is needed before completion |

Step 2 is an `InputRequiredResult`, which can carry `InputRequests`. The retry in step 3 brings the matching `InputResponses`.